**Q: I assumed an AI-made spreadsheet would just be pasted numbers I can't verify. Is that how Claude Sheets works?**

No. In Claude Sheets, the beta spreadsheet built into Claude, formulas stay in the cells, so you can see and check how each number was calculated. Claude can write formulas that work across tabs and can add new tabs itself. It can also apply formatting and conditional formatting, and add dropdowns, checkboxes, and charts.

You can follow the changes as they happen, too. Whenever Claude modifies a sheet, each edit is outlined as it lands, which shows you what changed. Claude Sheets is offered on Pro, Max, Ultra, Team, and Enterprise plans.